**The onboarding note with a gap in it**

A new hire joins a team that builds a warranty-claims assistant for an appliance repair company. The onboarding note gives her the Google Cloud project ID and confirms that she has been granted `roles/claude.user`. She sits down to write her first request to Claude, and a teammate tells her that one value is still missing from the note.

The missing value is the workspace ID. Everyone who calls Claude Models on Google Cloud (Anthropic managed) needs it, and it is found in the Claude Console.

Her role lets her send messages, but among the three predefined IAM roles only `roles/claude.admin` opens the Claude Console. The person who ran the setup should click **Open Claude Console** on the Claude page in the Google Cloud console, find the workspace ID, copy it and pass it on to her and the other developers.